`line`, a per-model field in the Claude Models API, names the model line, and it is the value to read when grouping models, in place of inferring a family from the `id`. Claude Opus 4.5 and Claude Opus 4.6 each report `opus`. Two cases need handling in code: `line` is `null` for a model that belongs to no line, and unfamiliar values may appear because Anthropic might add more lines.